**Carrying a Claude fallback position to another process**

A conversation that resumes in a different process loses track of the fallback entry that took over, since that record exists only in memory. Save the position, then apply it to a fresh state object in the new process. Go reads it with `Index()` and writes it with `SetIndex()`, C# calls it `Index`, Java `index()`, and Python, TypeScript, PHP, and Ruby `index`. The object is `BetaFallbackState`, part of the beta client-side refusal fallback middleware.